**Connectors Directory and chat suggestions as entry points**

The Connectors Directory and chat suggestions are places from which a person can add a connector in Claude and be offered **Continue with Claude** in a dialog box. In this beta flow, the request that Claude sends to the developer's authorization server is identical from every place that displays the dialog box. One implementation therefore covers all of them, with no separate handling for each place.